`SKILL.md` is the standard entrypoint for an agent skill, according to a note in the RTMS 5-Minute Preflight Runbook of the partner-built Zoom plugin in anthropics/knowledge-work-plugins. The same note adds that `SKILL.md` also serves as a navigation convention for larger skill docs. The runbook, kept in `skills/rtms/RUNBOOK.md`, classifies itself differently: it is an operational convention that is recommended, and it is not a required skill file.